A new contributor named Tomasz has cloned the anthropics/claude-code-action repository and wants to know which files in the `base-action` directory to read first, before touching anything else.

The CLAUDE.md file of the Claude Code base action, a GitHub Action for running Claude Code within GitHub workflows, names two core components. The first is the action definition in `action.yml`, which defines the inputs, the outputs and the composite action steps. The second is prompt preparation in `src/index.ts`, which runs Claude Code with specified arguments.

That split tells Tomasz where to look. If he needs to see what the action accepts, what it returns or which steps it contains, he opens `action.yml`. To follow how Claude Code gets run with its arguments, he reads `src/index.ts`.